**Why clear environment variables before running Compose?**

*Question:* A teammate's runbook for upgrading self-hosted Claude Managed Agents on Docker Compose opens with an `unset` line. It looks like superstition to me. Can I drop it?

*Answer:* Keep it. In the terminal where you'll run the Compose commands, enter this first:

```bash
unset ANTHROPIC_BASE_URL ANTHROPIC_API_KEY ANTHROPIC_AUTH_TOKEN
```

If any of the three variables is still set, Compose passes its value to your server, and the server uses it for model calls. Suppose you had exported a base URL and a personal key for some local testing earlier in the day: the upgraded server would pick up both. The line covers only the terminal you run it in, so repeat it if you open another one for Compose commands.